**Revvity Signals AI: the listing and its parts**

Revvity Signals AI is a listing in the Claude marketplace. Its one-line summary reads "Natural language access to Signals electronic notebook", and it provides that access by connecting Claude.AI assistants to the Revvity Signals scientific intelligence platform.

Several similar names appear in the listing, and each refers to something different. Revvity Signals AI is the name of the listing itself. Revvity Signals is the platform on the other end of the connection. The Signals AI MCP Server is the server that the listing describes. The Revvity Signals AI Connector is the single entry under the listing's Tools heading.

According to the listing, the Signals AI MCP Server brings two things together. One is foundation-model reasoning. The other is what the listing calls "trusted scientific intelligence", drawn from Signals, ChemDraw, BioDesign and related scientific systems. Three systems are therefore named, and the phrase "related scientific systems" extends the set without naming further members.

This combination, the listing says, enables natural-language interaction with five kinds of scientific content:

- experiments
- compounds
- sequences
- materials
- scientific results

The five items cover the work itself (experiments), the things studied or used (compounds, sequences and materials) and the outcomes (scientific results).